**Worked Example: Cost per Task with Claude Models**

Suppose a team runs coding tasks and wants to lower its spending without losing much quality. Anthropic's model selection article of July 24, 2026 offers three ideas that bear on the decision.

**Comparing cost per task.** The team's first instinct might be to pick the model with the lowest price-per-token. Anthropic argued that cost-per-task is often lower for more intelligent models, especially at lower effort levels, even if each token costs more. More capable models often get most tasks right in fewer turns and with less thinking time. A smaller starting model has a further drawback: it can make model failures harder to distinguish from setup failures.

**Adjusting effort level.** The team can also change effort level, which shifts the balance of quality, speed and cost. Higher-class models at higher effort give the best possible performance, according to Anthropic, while higher-class models at lower effort can sometimes be more efficient than smaller ones.

**Adding an advisor.** Under the advisor strategy, a faster, lower-cost worker model, called the executor, calls a more intelligent model to check its plan and evaluate its work. The executor is coached only when needed. Anthropic reported that on SWE-bench Pro, Sonnet 5 with a Fable 5 advisor came within 10% of Fable 5's score at 63% of the price of using Fable 5 for the whole task.

To read that ratio, set the price of running Fable 5 for the whole task at 100 units. The Sonnet 5 executor with its Fable 5 advisor would then cost 63 units, a saving of 37 units. The reported figures apply to SWE-bench Pro.